Measuring how often a custom skill is used in chat isn't possible through admin analytics in some Claude Enterprise organizations. Chat usage is excluded, unified Claude experience chat too, and a placeholder stands in for custom skill and plugin names while custom connectors go unnamed. The Claude Enterprise Analytics API and the claude.ai dashboard behave alike here. Thumbs up and thumbs down ratings are unavailable as well, and no organization setting restores Claude smart reports. All of these limits come from customer-managed encryption keys (CMEK).